# On-call runbook: "the session isn't finishing" on a self-hosted Claude Managed Agents server

Use this runbook when a user reports that a session on a self-hosted Claude Managed Agents server has made no visible progress. Work through the steps in order.

1. **Ignore the silence of the webhook endpoint.** A self-hosted server sends no webhook notifications, so their absence says nothing about the session. Read the session's event stream instead.

2. **Look for retries in the stream.** Search for `session.error` events whose `retry_status` has the type `retrying` (the field is `retryStatus` in the Java and PHP SDKs and `RetryStatus` in C# and Go). Such events mean that the server is retrying. The session stays `running` throughout, so a query for `rescheduling` sessions returns nothing and can't confirm or rule out a retry.

3. **With no error events, check the workers.** Workers poll an environment for work, and the server lets a session start even when none is polling. The session then stalls, without any error, on the first call that requires a worker. Earlier successful MCP or web tool calls don't prove that a worker exists, because those tools run without one. Make sure that a worker is polling the session's environment, and keep one polling every environment.

4. **Handle a slow session list calmly.** If listing sessions hangs during the investigation, the server may be loaded. It holds a list request for up to 60 seconds before returning a `529` error. Read the `retry-after-ms` header, wait for that time, and repeat the request. Reduce the page size or the number of simultaneous requests to lower the load.